The backend of a fitness-coaching app on Claude Platform on AWS cannot read user profiles, although its role's IAM policy names `aws-external-anthropic:GetUserProfile`. The developer copied the statement from another one that points at the app's production workspace, so its `Resource` is an ARN of this form:

```text
arn:aws:aws-external-anthropic:{region}:{account-id}:workspace/{workspace-id}
```

That ARN is the cause. On Claude Platform on AWS, the user profile actions are account-scoped, just as `ListWorkspaces` is. A statement that names a workspace ARN as its resource grants none of them. The fix is to place the profile actions in a statement that uses `Resource: "*"`. The same rule covers the whole group: `CreateUserProfile`, `GetUserProfile`, `ListUserProfiles`, `UpdateUserProfile`, `DeleteUserProfile` and `CreateUserProfileEnrollmentUrl`.